**`rbac_group_status`**

`rbac_group_status` is a field of each RBAC Group summary in the Claude Code Managed Settings API, which is in beta and limited to Claude Enterprise organizations. It is an object, not a plain string, and its `type` takes one of three values. `active` means the group is still one of the organization's RBAC Groups, `deleted` means it is not, and `unknown` means this cannot be checked right now.

```json
"rbac_group_status": {
  "type": "active"
}
```